**Worked example: recording three rounds as hillclimb/v2 variants**

In a hillclimb eval, each version of the system under test is a `Variant` in the `variants` array of `state.json`, which the renderer turns into `report.html`. Suppose a team ran a baseline, edited the system prompt, then edited the tools, and found the prompt edit performed best. The relevant fragment looks like this:

```json
{
  "variants": [
    { "id": "baseline" },
    { "id": "v1", "target": "system_prompt",
      "change_rationale": "Ask for **shorter** answers." },
    { "id": "v2", "target": "tools",
      "description": "Reworded tool descriptions" }
  ],
  "summary": { "best_variant": "v1" }
}
```

Only `id` is required on a variant. The fields `label`, `description`, `target` and `change_rationale` are optional, and `target` takes one of `"system_prompt"`, `"skill"`, `"tools"` or `"code"`.

Order matters twice. Whichever variant comes first is treated as the baseline. And if `summary.best_variant` were omitted, the last variant would be assumed the winner, which here would crown `v2` by mistake. Naming `v1` explicitly avoids that.

The markdown in `change_rationale` renders above the variant's diffs. Those live in an optional `diffs` object with two arrays of `{ rel_path, unified_diff }` entries. For `v2`, `incremental` would compare it with `v1` (vN against vN-1, from `change.patch`), while `cumulative` would compare it with the baseline, recomputed from snapshots.